**`AADSTS50011` with the browser flow**

`AADSTS50011`, shown in the browser during the browser sign-in flow of Claude Desktop on 3P with Microsoft Foundry, means that the redirect URI is missing from the Entra ID app registration or does not match. Under **Authentication > Mobile and desktop applications**, add:

```
http://127.0.0.1/callback
```

Enter the literal address `127.0.0.1`. Do not use `localhost` in its place.